The Marketplace subscription is step 1 of setup for Claude Models on Google Cloud (Anthropic managed), the Claude API operated by Anthropic and accessed through your Google Cloud project. It requires permission to purchase in Google Cloud Marketplace on your billing account. Find the listing that carries the product's name, click **Subscribe**, and complete the purchase flow. Then go back to the listing and click **Manage on Console**, which opens the Claude page in the Google Cloud console.